**Why do the MCP tunnel containers have such odd stop grace periods, 35s and 70s?**

Each one is chosen to outlast a timeout in that component's own config. In the Claude Enterprise reference Compose file, `mcp-proxy` has `stop_grace_period: 35s`, which exceeds `shutdown_timeout` in the proxy config (`30s` in the sample `config/mcp-proxy.yaml`). `tunnel-client` has `stop_grace_period: 70s`, which exceeds `drain_timeout` in the client config (`60s` in the sample `config/tunnel-client.yaml`). If you raise either config timeout, keep the matching grace period longer than it.

Both services also share a restart policy, `restart: unless-stopped`.